Belonging to the right Claude Console organization may be all the access you need: sign in at https://platform.claude.com and switch to the organization that already has it. If none of your organizations has it, contact your Anthropic account team and make a request. Those are the two routes to self-hosted Claude Managed Agents, in which agents run on your own server and operations such as pausing an agent are sent to that server.